The grant-rfp-writer skill in Anthropic's small-business plugin says the most common scoring failure is a well-written section that answers something near the requirement but not the requirement itself. Its fix is to re-read the requirement after drafting and check it literally, phrase by phrase. In its example, the requirement is "Describe your approach to maintaining service in occupied facilities." A proper answer covers noise, hours, access, disruption and safety around building users, while the bad answer offers three pages on the company's general maintenance methodology.